A developer who moves an agent from `claude-sonnet-5` to `claude-opus-5-5` does not need to recheck whether event notifications remain available. The mechanism that reports major state changes without polling, webhooks in Claude Managed Agents, carries one status across the whole supported model list: beta. Model choice therefore has no effect on webhook availability, provided that the model is one Managed Agents supports, such as `claude-fable-5-2` or `claude-haiku-5-5`.